Working with Claude at one's own pace, without a five-hour limit, is a benefit of the Ultra plan that depends on one condition: the account must be verified. Until Anthropic has automatically verified it, the account operates under a temporary limit. Even after verification, Ultra's weekly usage limit continues to apply.